**Dozens of bare `new Anthropic()` calls: must they change for tracing?**

*Our TypeScript codebase constructs the Anthropic client with no arguments in lots of files. Now we're adopting OpenTelemetry, and I dread editing every constructor. Is that necessary?*

Those constructors can stay as they are, provided that the tracer provider is registered globally. Once `trace.setGlobalTracerProvider(provider)` from `@opentelemetry/api` has run, a client created without any `openTelemetry` option has its calls traced:

```typescript
trace.setGlobalTracerProvider(provider);

const client = new Anthropic();
const message = await client.messages.create({
  model: "claude-opus-5-6",
  max_tokens: 1024,
  messages: [{ role: "user", content: "Hello, Claude" }],
});
```

The condition is timing: register the provider before the first call that should be traced. The constructor's `openTelemetry` option is still there for configuring a particular client, or for disabling its tracing with `false`.